**Choosing how long to pause**

A video-subtitling service runs transcriptions in the background. Its loop always pauses ten minutes for them, even when Claude's request named a shorter time.

Anthropic's Python example of an async tool loop on the Claude Messages API computes the limit for holding a wait call, that is, leaving it unanswered. The limit starts at the wait tool's `max_wait_seconds` and drops to the smallest integer `timeout_seconds` in the wait calls' input:

```python
MAX_WAIT_SECONDS = 600
wait_tool = {"type": "wait_20261101", "name": "wait", "max_wait_seconds": MAX_WAIT_SECONDS}

calls = [block for block in response.content if block.type == "tool_use"]
limit = 0
if all(call.name == "wait" for call in calls):
    limit = MAX_WAIT_SECONDS
    for call in calls:
        timeout = call.input.get("timeout_seconds")
        if isinstance(timeout, int):
            limit = min(limit, timeout)
```

Unless every call in the response is `wait`, the limit stays 0. A finished transcription ends the hold sooner. The example uses `claude-opus-5-6`; async tools need a supporting model.